**One conversation, one timeline**

A tutoring app makes a new Claude Agent SDK `query()` call each time a student replies, all against the same session. Its developer, Olga, wants to review a whole lesson in her tracing backend rather than as scattered pieces.

Agent SDK spans carry a `session.id` attribute by default. Filtering on that attribute displays several `query()` calls against one session as a single timeline.

If the filter finds nothing, Olga should check `OTEL_METRICS_INCLUDE_SESSION_ID`. Claude Code, the CLI that the SDK runs, omits `session.id` when that variable is set to a falsy value. There is a second place to look on Claude Code v2.1.300 or later: the main session's spans include the session ID in `gen_ai.conversation.id` even with the variable off.

These OpenTelemetry spans require `CLAUDE_CODE_ENHANCED_TELEMETRY_BETA=1`. Tracing is in beta, so attributes may change between releases.